Header or body? For attributing a Claude request to an end customer's `uprof_` user profile, the answer depends on the platform. The Claude API reads the `anthropic-user-profile-id` header, while Amazon Bedrock expects the ID inside the request body, at the top level. Confirm first that the Bedrock model and endpoint in use accept it, since sending it to others can produce a 400. The Bedrock field is `user_profile_id`:

```json
{ "user_profile_id": "uprof_..." }
```